An agent that works for a long stretch without producing events can outlast the connection that is watching it. After 10 minutes with no events, a self-hosted Claude Managed Agents server can close the session's stream, and ongoing work by the agent doesn't prevent that. A closed stream therefore doesn't show that the turn has finished. Python code that only iterates over `client.beta.sessions.events.stream` makes no new connection after such a close.